**Briefing: Anthropic's "Modernizing Legacy Code with Claude Code" Webinar**

**Format.** The session is an on-demand webinar from Anthropic. It features live demos, with Claude Code shown at work modernizing real codebases.

**Presenters.** Anthropic's Applied AI team and its Claude Code team present the webinar. Three featured speakers are listed, all from Anthropic:

- Belinda Neal is Managing Director for Financial Services.
- Harsh Patel represents Applied AI.
- Morgan Lunt represents Claude Code.

**Demos.** Anthropic names two of the demonstrations. One is a migration from COBOL to Java, in which code moves from one programming language to another. The other is an upgrade from Java 8 to Java 17, in which code stays in the same language and moves to a later version. The codebase in the Java upgrade runs to roughly 500,000 lines, and Anthropic gives that figure as an approximation.

**Tooling.** The presenters go inside the code modernization plugin. That part of the webinar has three components: how the plugin works, how to install it, and how viewers can run it on a codebase of their own. Anthropic describes the session as showing viewers how to get started on their own code, so the webinar pairs its demonstrations on other codebases with instructions for applying the plugin to one's own.